A network technician has placed the company's agents in their own walled-off part of the network and considers them contained. Anthropic's guide "Zero Trust for AI agents" ranks that measure second. Network segmentation can still reduce blast radius (how far a compromise spreads) and noise, but the guide calls it a backstop. An attacker who can reach a segment boundary will pivot through it if the services on the other side accept any caller from that network. The primary control is identity-based isolation, enforced at the receiving end. In practice, the technician ensures that every workload carries its own cryptographic identity and that each service accepts connections only from the specific callers its policy names. A request then needs a named identity to be accepted, and arriving from the right network is not enough.